**Getting the reasoning count without assuming it is there (Claude API, Python)**

Code that logs how many tokens Claude spent reasoning should first confirm that the response carries a usage breakdown. Python's assignment expression does the test and the binding in one line, which is how Anthropic's example agent handles it: when the breakdown is missing, the body is skipped. The overall output figure sits one level up, at `response.usage.output_tokens`, and the reasoning figure is found at `response.usage.output_tokens_details.thinking_tokens`.

```python
print(response.usage.output_tokens)
if details := response.usage.output_tokens_details:
    print(details.thinking_tokens)
```